An energy company's regulatory attorney has just left a meeting where the general counsel decided to live with a known mismatch between a new rule and an internal policy. She has to record who made that call and why, without labelling the item as fixed.

Risk acceptance is handled by the `/gaps` skill in the Regulatory Counsel plugin (regulatory-legal), from Anthropic's claude-for-legal GitHub repository. The skill tracks such mismatches, called gaps, and she runs it with the accept option and the gap's identifier:

```
/gaps --accept GAP-ID
```

Given `--accept`, the skill tells Claude to record two things: the risk-acceptance rationale, which is the reasoning for the decision, and the acceptor, the person who accepted the risk. It also tells Claude to set the gap's status to risk-accepted. In her case the acceptor is the general counsel.